The `data-consolidate` skill in Anthropic's Claude for Manufacturing plugin gives a quick-start sequence. It identifies each export file by name and header signature, then reports each source's timestamp and coverage window before joining anything. Next it pulls the ERP (NetSuite or Infor M3) and any live CMMS connector, scoped to the same window. It normalizes keys, logging every rule that fires, and joins around five anchors: part, production work order, sales order, lot and asset. It classifies every mismatch, proposes each fix, applies nothing without a yes, and emits the dataset and data quality report.